Orange, a manga startup that translates digital manga into English with Claude, aimed to use AI to break down language barriers in entertainment, according to Anthropic's case study. It planned to make manga accessible to global readers while ensuring proper compensation for creators. It also planned to expand its use of Claude beyond manga to anime and other forms of entertainment.